**Question:** If I ask a Claude Compliance API list endpoint for an enormous `limit`, it just clamps to the biggest page it can serve, right? I'd like to hardcode one large number.

**Answer:** It doesn't clamp. A `limit` above the endpoint's maximum fails validation and returns a 400 `invalid_request_error`, for example:

```text
limit: Input should be less than or equal to 1000
```

The number in that message is the maximum for the endpoint that you called, and it isn't a platform-wide figure. Each Compliance API list endpoint has its own `limit` range, so a single hardcoded value may be valid on one endpoint and rejected on another. Look up each endpoint's parameter constraints in the Compliance API reference, and keep a separate page size per endpoint.